Beatriz is scoping a Ruby assistant for a chain of gyms. She wants to set an allowance of tokens for the work Claude does, and she wants the API to hold a profile for each member who uses the assistant. The shared project template is still on version 1.34.0 of the Anthropic Ruby SDK, where she finds neither.

Both arrived in the very next release. Version 1.35.0, released on 2026-04-16, added token budgets and `user_profiles`, alongside the `claude-opus-4-7` model. Raising the template to 1.35.0 or later gives her both.

User profiles kept growing after that. Version 1.68.0 (2026-09-01), for example, added sorting the user profile list by name with `order_by=name`. Token budgets are listed separately from session budgets, which the SDK added in version 1.61.0 (2026-08-07).